In the datapack-builder skill of Anthropic's investment-banking plugin (financial-services repository), two groups of quality checks deal with how an Excel data pack is organized and how it looks. The structure and completeness checks confirm that all required tabs are present in the proper sequence, that the executive summary fits on one page, that the flow runs logically from summary to detail, and that no data is missing. The professional presentation checks review minimal borders used only for structure, 2-space indentation for sub-items, single and double accounting underlines, and column widths that are neither too narrow nor too wide.